A data journalist keeps a download script whose request header contains her account email. Running it through Claude Code gets refused, although the command line itself shows no address.

```
python3 fetch.py
```

Claude Code's privacy mod, which stops the signed-in address from going out as a client's identity, reads more than the line. For Bash, PowerShell and Monitor calls, it tests the whole input and also the text of each script that the `command` names outside a git or gh command. The call is refused if they hold the address and a word that declares who is calling, such as `User-Agent`. A line that only touches files, like `cat fetch.py`, has no scripts read.

Other tools listed in the mod's `shellTools` option, up to `MOST_NAMED_TOOLS` names, get the same test on their whole input and on each script named anywhere in it.